Updating your tooling is one of the prerequisites for listing Claude Academy enrollments (one member's record in one course) through the Admin API. A developer in a Claude Enterprise organization without HIPAA readiness enabled who plans to call a method such as Python's `client.organization.academy.enrollments.list` needs the latest release of that SDK. The same holds at the command line: calling the enrollments endpoint with the `ant` CLI requires the latest CLI.